The return value of `client.Messages.Batches.ListAutoPaging` in the Claude Go SDK is a lone iterator over Message Batches, which are asynchronous groups of Messages API requests. No error comes back beside it, so the assignment has a single variable on the left. Failures surface through `iter.Err()`, which is checked once the `for iter.Next()` loop has finished.

```go
iter := client.Messages.Batches.ListAutoPaging(ctx, anthropic.MessageBatchListParams{Limit: anthropic.Int(20)})
for iter.Next() {
    fmt.Println(iter.Current().ID)
}
if err := iter.Err(); err != nil {
    log.Fatal(err)
}
```